**Q: Laptop goes in my bag in ten minutes. Everything is pushed to GitHub. Can Claude Code still finish a long refactor?**

Yes, pick a cloud session. It runs in a cloud VM that starts from a fresh clone of your repository, so it keeps working after the laptop closes. It is the right choice when your GitHub repository holds everything the task needs and your computer can't stay on. Remote Control, the alternative, runs on your own machine and needs it powered on.

Run `git status`, push anything the task still needs, and then start the session:

```
claude --cloud "Refactor the billing module"
```

Cloud sessions are available on Pro, Max, Ultra, and Team plans, and to Enterprise users with premium seats or Chat + Claude Code seats. A session stops after a period of inactivity.